An IT administrator at a small courier company has a drawer of spare Android phones bought over many years. Drivers have asked whether they can have Claude on them, and he needs a simple rule for sorting the handsets before handing them out.

The rule comes from the operating system requirement of Claude for Android, Anthropic's Claude app in the Play Store: it supports Android 8.0 Oreo and above. Phones on 8.0 or a later version meet that requirement, and phones on anything earlier run an unsupported version.

Passing the version check doesn't settle everything. An unsupported device or an unsupported region can also keep Claude for Android from appearing in the Play Store. For each phone that qualifies, he searches for "Claude by Anthropic" and clicks "Install" on the listing.